**I run a small catering business and I'm new to Claude plugins. Most proposal tools I've seen seem aimed at agencies. Would the Automations.app one have anything for me?**

Catering is named directly. The Proposal & eSign Proposals plugin, made by Automations.app and available in the Claude marketplace, includes a component called `events-and-field-services-proposals`. Its listed purpose is to write event, photography, catering, construction, field services, facilities and logistics proposals. That puts a caterer in the same component as an event business, a photographer, a construction firm, a facilities provider or a logistics company. It is one of six components in the plugin, and marketing and digital proposals are handled by separate ones, `marketing-proposals` and `creative-and-digital-proposals`.